**Q: Looking at the math flow in `k12-lesson-plan-creation`, it seems like most of the Knowledge Graph calls could run in parallel. Am I reading that right?**

You are. In the mathematics sequence of this skill from anthropics/k12-teacher-skills, only two values pass between Learning Commons Knowledge Graph calls: the standard's `caseIdentifierUUID`, and the `lessonIdentifier` that `find_curriculum_lessons` returns. That produces three stages. First, the standard is resolved with `find_standard_statement` using `academicSubject="Mathematics"`. Second, the prerequisite, learning-component and misconception calls go out together with `find_curriculum_lessons` as one parallel batch, each with its full parameters. Third, materials are fetched with `find_materials_for_lesson`, which needs the `lessonIdentifier`.